**What header and base URL do I need for project tags in the Claude Admin API?**

Project tags are in beta, so send the beta header value `ce-project-tags-2026-10-09` with your requests. Every project tag endpoint in the Admin API shares one base path:

```
https://api.anthropic.com/v1/organizations/apps
```

Append the endpoint's own path to that base. To list your organization's tag keys, for example, the request is:

```
GET https://api.anthropic.com/v1/organizations/apps/project_tag_keys
```

The base is the same whether you work with tag keys, the values on a tag key's list, or the tags on a single project.